A dependency-tree audit, as suggested in Anthropic's guide "Zero Trust for AI Agents," is a one-hour exercise: point a frontier model at the lockfile and ask which dependencies overlap and what migration would look like. The guide says this often surfaces consolidation worth doing. Its rationale is that most large codebases accumulate multiple libraries doing the same job, such as several HTTP clients or several JSON parsers, each adding attack surface for no functional gain.